Console Admin API keys, which have the form `sk-ant-admin01-...`, work with the Claude Code Analytics API but have no ability to call the Claude Enterprise Analytics API. The Enterprise API takes an Analytics API key created in claude.ai. If an organization uses both the Claude Platform and Claude Enterprise, it can provision one key of each type and use each analytics API for that API's own data.